**Our escalation queue is defined by a rule: the customer tried a fix and the problem persists. No particular words give that away. Which approach handles a class like this?**

Claude is the better fit. Your queue is a class defined by conditions instead of by examples, and Claude excels at applying the underlying rules in that situation. Traditional machine learning often relies on simple pattern matching or on bag-of-words models, which represent a text by the words it contains. When classification rules rest on semantic understanding, that is, on what a support ticket means, you have one of the key indicators for using a large language model such as Claude.